Asking Claude to summarize a PDF from Java takes one user message with two parts: the document and the written request. In the Claude Java SDK each part becomes a `ContentBlockParam`. The text is wrapped with `ofText`, the `DocumentBlockParam` with `ofDocument`, and the list of both is passed to `.addUserMessageOfContentBlockParams(...)`.

```java
DocumentBlockParam doc = DocumentBlockParam.builder()
    .source(Base64PdfSource.builder().data(base64String).build())
    .build();

MessageCreateParams params = MessageCreateParams.builder()
    .model("claude-opus-5-6")
    .maxTokens(16000L)
    .addUserMessageOfContentBlockParams(List.of(
        ContentBlockParam.ofDocument(doc),
        ContentBlockParam.ofText(TextBlockParam.builder().text("Summarize this").build())))
    .build();
```